A weather-alert service for sailors runs Claude in two places, Claude Platform on AWS and Microsoft Foundry. Its lead developer wants one organization-wide switch that stops Claude from reaching remote tool servers, and also hopes the switch will silence a laptop script that talks to a local tide-table server.

The relevant switch is **Allow access to the MCP connector**, an organization setting for the beta MCP connector, which links the Messages API to remote Model Context Protocol (MCP) servers. Three platforms offer it: the Claude API, Claude Platform on AWS, and Claude Models on Google Cloud (Anthropic managed). The AWS deployment is therefore covered. Microsoft Foundry supports the connector in beta but isn't among the platforms with the setting. The laptop script keeps working too, because the setting governs only the connector and has no effect on MCP clients that developers run themselves.